While drafting a design document for a travel-booking assistant, a solutions architect reaches the line that says where the application will send its Claude requests. The team has chosen to reach Claude through Google Cloud with Anthropic running the service, and she needs to write down the options.

There were two when Anthropic announced the general availability of Claude Models on Google Cloud (Anthropic managed) on October 22, 2026: the offering was available with US and Global endpoints. An endpoint is the address to which an application sends its API requests. Her document can list US or Global as the choice. Because Anthropic described these as the endpoints "currently available" on that date, the list reflects the offering at its general availability announcement, and she should date it accordingly in the document.